Anthropic needs confirmation from AWS that an applicant really owns the AWS account it puts forward for the Enterprise Frontier Safeguards (EFS) platform program on Amazon Bedrock. Outbound identity federation makes that confirmation possible, so enabling it comes ahead of the application itself. The applicant enables it in its AWS account with this AWS CLI command:

```bash
aws iam enable-outbound-web-identity-federation
```